**Two engineers prepare a slide about their Managed Agents setup**

Priya had drafted one slide on the team's self-hosted workers, the prebuilt Go SDK processes that claim Claude Managed Agents sessions and run their tool calls. Tomás read it over her shoulder.

"You wrote 'beta on AWS'," he said. "That makes it sound as if the Claude API is further along."

"Isn't it?"

"Both have the same listing. On Claude Platform on AWS the prebuilt workers are beta on all models, exactly as on the Claude API."

Priya fixed the line and pointed at `managed-agents-2026-04-01`. "People will ask what this string is for."

"Call it the required beta header. A beta header gets you experimental features and new model capabilities that haven't become part of the standard API yet."

She scrolled to the data handling bullet, which said only "see terms". Tomás suggested naming what the terms apply to. "There are three endpoints, `/v1/agents`, `/v1/sessions` and `/v1/environments`. They aren't eligible for zero data retention, or ZDR, unless it's self-hosted Managed Agents under Legacy ZDR. They aren't HIPAA eligible either."

"Can I shorten that to 'not eligible for ZDR or HIPAA, except self-hosted under Legacy ZDR'?"

"That version attaches the exception to both statuses, and it belongs to ZDR alone. The HIPAA entry states no exception and applies to all Managed Agents sub-features."

Priya split the bullet in two, put the exception on the ZDR line only, and listed the three endpoints underneath.